Don't tell your account team, or confirm in the Verification Portal, that your current organization is free of protected health information (PHI) if your company has two things at once: a Business Associate Agreement (BAA) with Anthropic and Legacy Zero Data Retention (ZDR). A company in that position takes a different route to Enterprise Frontier Safeguards (EFS, in beta) for Claude, which is to use EFS in a new organization.